**`Bash` and egress in self-hosted Claude Code sessions**

`Bash` belongs to the default pre-approved tool set in Claude Code self-hosted sessions. Shell commands that open outbound connections therefore run with no permission prompt, even when auto mode is not in use. For that reason, default-deny egress, meaning outbound traffic restricted at the network layer to the hosts sessions need, applies whichever permission mode a session uses. Self-hosted environments are available in public beta on Team and Enterprise plans.